**Counting tools for a building-automation agent**

A developer is wiring Claude Opus 5.6 into an office control system. A script generates one tool per action, such as dimming a room's lights or setting a thermostat, and produces 300 definitions. The developer wants every argument held to its declared shape before it reaches the hardware.

Strict tool use fits this goal. It is one of the structured outputs features in the Claude API: adding `strict: true` to a tool holds that tool's inputs to its schema. On Claude Opus 5.6 and Claude Sonnet 5.6, a single request can have up to 256 strict tools, so 300 is over the limit.

The developer can send only the tools relevant to each request, or merge near-duplicates. One `set_lights` tool with an `enum` of room names, for instance, replaces a separate tool for every room.